**A low attempt count can still mean Claude Code ran out of retries**

Each time Claude Code re-issues an API request following a streaming failure, its attempt counter begins again from `1`. As a result, a request that exhausted every retry on a transient error may report fewer attempts than the upper bound. That bound is the effective retry limit plus one, or 11 by default. The counter appears in OpenTelemetry data as the `attempt` attribute of the `claude_code.api_error` event, so a check for exactly 11 can miss exhausted requests.